**A gateway that used to warn and now stops at start**

An administrator whose gateway once started with a warning may find that it halts at start after an update and reports a key by name. The trigger is a `desktop:` policy key that Claude Desktop is unable to use from a gateway. Turning the warning into a stop was part of Claude Code 2.1.300 (October 14, 2026), and the command affected is `claude gateway`.